A property management company narrowed which URL paths on its maintenance system Claude can reach from Slack. The developer's watcher, which follows edits to stored logins, never fired.

The watcher listens for `ccr_agent_proxy_credential_updated`, a Claude Tag Activity Feed event (the Claude Tag API is beta and limited to Claude Enterprise organizations). A change to a credential's `path_prefixes` by itself doesn't produce it. That edit records only `ccr_agent_proxy_rule_updated`, so the watcher must subscribe to both event types.

For the credential event, `updated_fields` names what changed, with one renamed field:

```python
CREDENTIAL_FIELDS = {
    "display_name": "display_name",
    "host_constraint": "allowed_hosts",
    "auth": "auth",
}
```

Here the keys are the feed's names and the values are the credential fields. A watcher that searches `updated_fields` for `allowed_hosts` will miss host edits, which appear as `host_constraint`.